Claude's text editor tool can be used several times in a row to finish one request. The Claude Academy course "Building with the Claude API" shows this with a prompt asking Claude to open ./main.py, write a function that calculates pi to the 5th digit, and create ./test.py to test it. Claude views the existing main.py, replaces its contents with a new implementation that includes the pi function, and creates test.py with unit tests. The developer's code executes each operation.